# Code review: logging the ID of a deleted RBAC Group

A pull request adds a shell script that deletes an RBAC (role-based access control) Group through the Claude API and prints the ID of the group that was removed. The team works in a Claude Enterprise organization, the only kind that can use the RBAC Groups API.

```bash
curl https://api.anthropic.com/v1/organizations/rbac_groups/$RBAC_GROUP_ID \
    -X DELETE \
    -H 'anthropic-version: 2026-10-21' \
    -H "Authorization: Bearer $ANTHROPIC_API_KEY" \
  | jq -r '.id'
```

**The request is correct.** `$RBAC_GROUP_ID` fills `rbac_group_id`, the string path parameter that names the group to delete and the only path parameter that the endpoint takes. `-X DELETE` sets the method, and the `Authorization` header passes the API key as a Bearer token. The `anthropic-version` header is optional, and sending `2026-10-21` in it is fine.

**Change requested: stop reading `id`.** On success the endpoint returns HTTP 200 with a `DeletedRBACGroup` object made of `type`, `rbac_group_id` and `id`. The `id` field is deprecated in favor of `rbac_group_id`. It always has the same value, so switching fields does not change the output.

**Suggestion: test `type` as well.** A deletion response always has `type` set to `"rbac_group_deleted"`, which lets the filter print an ID only for a confirmed deletion:

```bash
jq -r 'select(.type == "rbac_group_deleted") | .rbac_group_id'
```

**Note for the script's users.** Groups with source type `"scim"`, meaning those provisioned by an identity provider, cannot be deleted via the API while a directory is connected.